`claude-mythos-5-1` (Claude Mythos 5.1, the previous version) and `claude-mythos-5` (Claude Mythos 5, the older version) are still served on the Claude API, yet neither is preferred for new work. Their preferred alternatives differ. In place of Mythos 5.1, the choice is `claude-mythos-5-2`, Claude Mythos 5.2, which is open to verified organizations only. In place of Mythos 5, the choice comes from the Fable family: `claude-fable-5-2`, Claude Fable 5.2.